Every quarter, Luis has to tell the board of a specialty coffee retailer how the online store performed. The directors want plain wording, a comparison with the previous three months, and a comparison with a year ago.

Google Analytics Skills by PaidSync.ai, a plugin in the Claude marketplace, has a skill called `ga4-results-recap` that writes this kind of summary from Google Analytics 4 (GA4) data. It produces a plain recap for a week, a month or a quarter. The measures it covers are sessions, users, engaged sessions, key events and revenue, each set against the period before and against last year. The breakdowns include channel, campaign and landing page.

For his board paper, Luis would choose the quarter. The skill can work from his GA4 exports or live through the PaidSync connector bundled with the plugin.